At a board meeting for a staffing company, one director objects to a proposed agent on the grounds that it will eventually get something wrong. The chief operating officer needs a fair standard for judging errors.

Curative, the employer health insurer whose Claude-based agent Gwen signs 2,000 to 2,400 new provider contracts a week, has a two-part practice for this: plan for mistakes, and compare them with the alternative. The alternative is people doing the same volume of work.

CTO Isaac Turner put the standard this way: "The bar isn't perfect. The bar is, if you had a thousand people signing contracts, how many mistakes would they make that you regret?" Curative has acted on real errors, too. After Gwen copied providers on internal notes about how high it could go, the company added a judge, running on Haiku, that reads every communication before it is sent.